**Q: One very active repo eats most of our Code Review spend. Can we cap it without capping the rest?**

Yes. Claude Code 2.1.354 added optional monthly spend limits per repository, which you set in Code Review admin settings. An admin has two ways to use them: set a default limit for each repository, or set a limit for just one repository. The second option fits your case, since it caps only the active repo. The purpose of the limits is to keep a busy repository from using up your budget, and each limit is monthly.